`mail:write` and `mail:write:admin`, Zoom's classic OAuth scopes for writing mail, cover mailbox configuration as well as emails, drafts and threads. As listed in the Zoom plugin of anthropics/knowledge-work-plugins, both are associated with creating, updating, patching and deleting mailbox labels. They also cover creating and deleting email filters, granting and revoking delegate access on the mailbox, and updating the mailbox vacation response setting.